Tomás runs IT support at a design agency and is labeled **Admin** in his Claude organization's members list. His manager asked him to stop staff from releasing plugins company-wide without a check, but he can't find the control anywhere.

The control he wants is the **Publishing** setting, which governs whether members can publish skills and plugins to the organization and whether requests need review. It sits under **Policy** in **Organization settings**, and the **Admin** role doesn't include those plugin settings.

On Team and Enterprise plans, Owners and Primary Owners can change **Publishing**. On Enterprise, a member whose custom role includes managing the organization's libraries can change it too; that permission is the **Libraries** row in the roles editor at **Organization settings > Roles**. If the agency is on Team, Tomás has to ask an Owner or Primary Owner. On Enterprise, he could be given such a custom role.